A freelance copywriter is about to draft for a new client and wants to know whether Claude can reach the brand information, rivals, audience profiles and subject areas that the client keeps in AirOps. He checks the AirOps plugin for Claude, which is listed in the Claude marketplace.

Six of the plugin's tools bear on his question. One is named for workspaces, `list_workspaces`, and three are named for Brand Kits: `list_brand_kits`, `get_brand_kit` and `list_brand_kit_competitors`. Alongside them are `list_personas` and `list_topics`. The listing says the plugin provides access to workspaces and Brand Kits, as well as AEO analytics, and it gives these tools by name only, without parameters or descriptions. The copywriter adds the plugin through the "Add to Claude" link on its marketplace page.